**Splice's Create tool in Claude: that's the one for searching out a single sample, correct?**

No, searching is the job of a different tool. In the Splice MCP Server, which music creators can add to Claude from the Claude marketplace, natural-language search belongs to Describe a Sound (Beta). The Create tool builds stacks, meaning sets of complementary sounds. Splice's listing says these stacks "can inspire your next project," which places Create on the ideation side of the server's discovery and ideation tools. Like the rest of the server, it works with Splice's catalog of royalty-free samples. Someone hunting for one particular sound would use Describe a Sound, while someone wanting a group of sounds that go together would use Create.